A backend engineer at a logistics company maintains a live service that sends recorded driver briefings to Zoom for transcription. He notices that one Zoom page says "SDK key" while his code reads `ZOOM_API_KEY`, and he wonders whether to rename things in production tonight.

The Scribe skill in the Zoom plugin for Claude advises checking first. Zoom's docs use `API key` / `API secret` on the AI Services auth page, `SDK key` / `SDK secret` on the Build-platform credentials page, and `ZOOM_API_KEY` / `ZOOM_API_SECRET` in quickstart code. The skill treats these differences as a portal/documentation naming drift issue. Its instruction is to verify the current credential labels in the Zoom developer UI before changing production code. The engineer should open the developer UI, see what the credentials are called there now, and only then decide on an edit.